During code review at a parking-reservation startup, someone flags the line `if event.get("user_profile_id"):` in the script that rebuilds hashes for Anthropic access records. A truthiness test skips empty strings and lets numbers through, and both outcomes are wrong for the Access Transparency transparency log (beta) on Claude Platform.

The log hashes each event as a leaf, and `user_profile_id` is an optional field of leaf version `0x02`. Whenever the Activity Feed serves a string for it, including `""`, that exact string goes into the leaf. When it is absent or `null`, the key stays out. Any other JSON value, such as a number, boolean, array or object, means that the verifier must reject the event. A type check in Python covers all three outcomes:

```python
value = event.get("user_profile_id")
if isinstance(value, str):
    leaf["user_profile_id"] = value
elif value is not None:
    raise ValueError("reject event: optional field is not a string")
```